A healthcare organization that wants Claude's workflows to reflect its own policies, data and use cases has a starting point supplied by Anthropic. The company's healthcare solutions page describes the material as something to customize: it gives "a starting point to customize workflows with your organization's policies, data, and use cases." Anthropic calls these starting points sample skills and lists them among the reasons Claude is made for healthcare.